Writing a scheduled job that reports agent policy status from her home directory, an automation engineer finds that the command exits with code 2 and prints `no config at ...`. She wonders why it does not simply use default settings.

The tool is `agentpolicy`, part of the `openshell-policy/` demo in Anthropic's `claude-quickstarts` repository, and the refusal is deliberate. Running on defaults would read and write a ledger (the record of policy decisions) that no dispatcher uses. Any `agentpolicy` command behaves this way when it finds no config. She can run it from the `openshell-policy/` directory, or set `AGENTPOLICY_CONFIG`. The demo's make targets set that variable to the copy that `make keys` maintains:

```
AGENTPOLICY_CONFIG=state/demo/agentpolicy.yaml
```

That path is relative to `openshell-policy/`.